Harvest planning at a vineyard takes an agent dozens of turns, so its developer configured it to discard older reasoning. A stronger model reviews the plan along the way, and those reviews now cost more than expected even though transcript reuse is switched on.

The reviews come from the advisor tool on the Claude Messages API (beta, header `advisor-tool-2026-03-01`), where an executor model consults an advisor model mid-generation. The tool's `caching` option prompt-caches the advisor's own transcript. Discarding reasoning is the `clear_thinking` context-editing setting, and any `keep` value other than `"all"` shifts the transcript quoted to the advisor on every turn, so the advisor-side cache misses.

Only cost suffers. The harvest advice is as good as it would be with cache hits. Setting `keep: "all"` on `clear_thinking` keeps the advisor's cache stable.